The founder of a growing company opens the shared inbox each Monday to a backlog of pricing questions, and some buyers have waited for days. She wants to hear how another team got out of that position.

Anthropic had tens of thousands of inbound requests every month, and its business development reps couldn't keep up. Carl Johnson, a sales development leader at Anthropic, wrote on September 30, 2026 that a buying agent built on Claude Managed Agents changed this. Inbound went from a queue the team couldn't keep up with to a conversation any buyer can start at any hour, with reps spending their time more efficiently.

The agent was deployed on the Contact Sales and Pricing pages, inside the product, and in emails. It holds thousands of conversations a day. The experience is opt-in: customers choose at the start between the agent and a sales rep.